# The `dev_ui/` directory of computer-use-best-practices

`dev_ui/` contains three developer UIs for the computer-use-best-practices project in anthropics/claude-quickstarts. `trajectory_viewer/` is a Streamlit transcript viewer. `tool_panel/` is a FastAPI tool-tester with per-tool forms and click-to-coordinate. `localization_demo/` is a label-localization demo of the resize/rescale round-trip. All three share the design tokens in `assets/anthropic.css`.

```
dev_ui/
  assets/anthropic.css  shared design tokens for all dev UIs below
  trajectory_viewer/    streamlit transcript viewer
  tool_panel/           FastAPI tool-tester (per-tool forms, click-to-coord)
  localization_demo/    label-localization demo (resize/rescale round-trip)
```